**Q: I don't like pasting config I can't read. In this Claude Desktop entry, what are `filesystem`, `npx` and `-y` doing?**

```json
"filesystem": {
  "command": "npx",
  "args": ["-y", "@modelcontextprotocol/server-filesystem@2.4.1", "/Users/username/Desktop"]
}
```

That entry sits under `mcpServers` in `claude_desktop_config.json` and starts the Filesystem Server, a local Model Context Protocol (MCP) server. The key `"filesystem"` is a friendly name for the server, and it is the name that appears in Claude Desktop. `"command": "npx"` runs the server with npx, a Node.js tool. The `"-y"` argument automatically confirms the installation of the server package. After it come the package name with its exact version, and then the directories that the server may access.